The "Sync" button is the step that follows saving a new SCIM group mapping in a Claude Enterprise organization. Group mappings enforce members' roles and seat tiers, but updating seat provisioning or seat roles through them does not resync existing members automatically. Clicking "Sync" runs a manual sync that recomputes roles and seat tiers for those existing members. The button is at Organization settings > Organization and access, under User provisioning.